Two Claude Code background sessions can use the same git worktree, and deleting only one of them leaves that checkout and its uncommitted changes on disk, even though the deleted session disappears from the list. Clearing the worktree takes three steps in order: let the remaining session finish, commit and push the work worth keeping, and delete the remaining session too. Whether you deleted with `claude rm` or in agent view (research preview, opened with `claude agents`), the sign of this situation is this message:

```text
worktree kept because session <id> also uses it
```